A finance manager's proposed aggregation rules all passed an earlier quality check, yet the creation call still came back with issues attached to one of them. She asks which verdict counts.

For TRES Finance rollup rules, which merge repetitive sub-transactions into daily or monthly entries, the server is the final authority. The tres-rollup-rules skill in the TRES Finance plugin for Claude Code first validates candidates with the tres-rollup-review skill, and that gate should already have caught problems. The `createSubTransactionRollupRules` mutation still re-checks matching transactions and overlaps, and it returns what it finds as `validationIssues`.

The server also enforces fixed rules. A rule's `startDate` must be before its `endDate`. An identical rule, meaning one with the same `rule` JSON, cannot already exist for the organization, so a rule that repeats an existing one's `rule` JSON is rejected.